An infrastructure lead at an online retailer has a deploy script with credentials attached, and a teammate suggests simply letting the agent run it. He would rather be able to list exactly what the agent can do and where. Anthropic's AI-native SDLC playbook recommends exposing deployment to the agent through MCP instead, using MCP servers for the deployment targets.

Deploy, status and rollback each become a tool, and the tools are scoped per environment. The result, in the playbook's words, is that "the agent's deployment powers are an allowlist rather than a shell script with credentials." The workflow that wrote and tested a change can then also ship it and roll it back, inside gates the organization defines per environment. One caveat applies to hooks: the playbook's example production gate only checks Bash commands, so deploy tools that Claude calls over MCP need a gate of their own.